**On cutover day I planned to send Claude Opus 5.6 only the last few messages of each open conversation, since a different model wrote the rest. Reasonable?**

Change that plan. When a conversation switches models during a move to Claude Opus 5.6, keep sending the full history in your Messages API requests, including the turns from before the switch.

A second conversation-handling step matters if you use compaction, the feature that produces summaries of a conversation: leave room for long summaries on Claude Opus 5.6. Neither step is tied to a particular old model. Both apply whether you come from Claude Opus 5.5, an earlier Opus model back to Claude Opus 4.1, or Claude Sonnet 5, 5.5, or 5.6.